The Code of Conduct of anthropics/claude-for-financial-advisors, Anthropic's GitHub repository for the Claude for Financial Advisors plugin, gives two ways to report unacceptable behavior. Anyone who experiences or witnesses it can contact a project maintainer directly through GitHub, or can open an issue if the report does not need to be private. Reports will be reviewed and treated as confidentially as the reporting channel allows. The repository's README separately warns that the project is a reference implementation that is not actively maintained or monitored, and that issues may not receive a response.